**How do I explain what a field means when the Claude Java SDK generates my structured outputs schema from a class? I never write the JSON schema myself, so where would descriptions go?**

Put them on the Java code as Jackson annotations from `com.fasterxml.jackson.annotation`, and the SDK carries them into the derived schema. `@JsonClassDescription` describes a whole class, while `@JsonPropertyDescription` describes a single field or getter method.

```java
import com.fasterxml.jackson.annotation.JsonClassDescription;
import com.fasterxml.jackson.annotation.JsonPropertyDescription;

static class Person {
    @JsonPropertyDescription("The first name and surname of the person")
    public String name;
}

@JsonClassDescription("The details of one published book")
static class Book {
    public String title;
    public Person author;
}
```

In this example, the `name` property and the `Book` class each get a description in the schema, and `title` remains an ordinary property without one.